**How do I make Claude Code use the whole million tokens before compacting?**

Run this in your session:

```text
/autocompact 1M
```

The command sets the auto-compact window, meaning how full the context can get before Claude Code compacts the conversation, for the model you're currently on. Current native 1M models such as Sonnet 5 and later, Opus 4.7 and later, Haiku 5.5, and the Fable models otherwise default to `auto` at 400K. On your own machine, the 1M size is saved for later sessions on that model version, so you don't repeat it each time. Compaction then runs at about 967K tokens, slightly short of the full million. A conversation you leave idle can still compact below that size unless you turn off idle compaction.